For a quarterly review, a startup's operations lead wants April through June Claude spending and tries to fit all three months into one request.

The Claude API's beta Get Cost By Dimension endpoint covers at most 31 days per range, so she needs a request for each month. The `ending_at` parameter is the exclusive end of the range, which means April ends at the first instant of May:

```
GET /v1/organizations/analytics/cost?starting_at=2026-04-01T00:00:00Z&ending_at=2026-05-01T00:00:00Z
```

`ending_at` is required when `time_bucket_width` is set. Otherwise it defaults to the earlier of now and `starting_at` + 31 days, so omitting it for 30-day April would pull in May 1. When `group_by[]` contains `claude_project_id` or a tag, the range limit can be lower than 31 days and `ending_at` can be required.